**Q: Opus 4.7, structured output task, top effort level. The bill jumped and it overthinks simple records. Expected?**

Yes, that matches known behavior. Effort (`output_config.effort` in the Messages API) determines how many tokens Claude spends, and `max` is the highest level. On Claude Opus 4.7, `max` can lead to overthinking on some structured-output tasks and on tasks that are less sensitive to intelligence. The cost picture is also unfavorable: for most workloads, `max` adds significant expense and returns only relatively small quality gains.

Keep `max` for frontier problems, and move up to it only when your evals show measurable headroom at `xhigh`. For your records, test a lower level. `high` is often the best balance of quality and token efficiency on Claude Opus 4.7, and `medium` fits cost-sensitive workloads.